Just before publishing, a plugin author named Wei notices that his Claude Code plugin reaches its hosted tool service at an address beginning with `http://`, with a token pasted straight into the configuration. He wants to know what else to tidy.

The plugin-dev mcp-integration reference gives five best practices for SSE (Server-Sent Events) Model Context Protocol (MCP) servers. The first is "Always use HTTPS, never HTTP". The others are to let OAuth handle authentication when it is available, keep tokens in environment variables, handle connection failures gracefully, and document the OAuth scopes required. Wei changes the address to HTTPS. If the service offers OAuth he relies on it and lists the needed scopes; otherwise he replaces the pasted token with a variable:

```json
"headers": {
  "Authorization": "Bearer ${API_TOKEN}"
}
```